**Go SDK user. Changing `ToolChoice` cost me a cache hit, so do I now have to worry that my earlier thinking blocks are invalid as well?**

No. Cache invalidation and thinking-block validity are separate matters in the Claude API. On models with preserved thinking, changing the tool choice setting leaves thinking blocks valid, even when the change invalidates the prompt cache. The same holds for changing the effort level.

The setting is `tool_choice` in the API, `ToolChoice` in Go and C#, and `toolChoice` in Java and PHP. The edits that do invalidate later thinking blocks on those models are different ones: changing the tools, the system prompt or an earlier message. Sending the affected blocks back after such an edit can produce a 400 error.